**Health Connect history and trend analysis in Claude for Android**

Health Connect gathers data from fitness apps and wearables, and Claude for Android reads it to analyze trends over time. If a user only recently started using Health Connect, there may not be enough historical data for trend analysis. Health features are in beta, available on Pro, Max, and Ultra plans to users in the US, and require Android 14 or later.